**What Claude voice mode is useful for**

Claude voice mode, a beta feature on all plans that lets a user speak to Claude and listen to its responses, is particularly useful in five situations:

- **Daily planning:** a briefing on what is coming up while getting ready for the day.
- **Learning:** exploring new topics while commuting, exercising, or doing chores.
- **Creative thinking:** developing ideas out loud when typing would slow things down.
- **Preparation:** practicing for interviews or important conversations through natural dialogue.
- **Capturing ideas:** talking through thoughts the moment they arrive.